**Q: Since the Claude API writes the compaction summary on the server, I figured the feature must be excluded from zero data retention. Correct?**

That assumption is mistaken. Threshold compaction, the beta feature in which the API automatically summarizes older context once a conversation reaches a token threshold, is eligible for zero data retention (ZDR). One condition comes with that status: restrictions apply to Covered Models. Although the summary is generated server-side, compaction results are returned and round-tripped statelessly through the API response. The eligibility applies to `/v1/messages` requests that use `context_management`. HIPAA is a separate status, and the feature is not HIPAA eligible.